A franchise of escape rooms hopes to bring a new Slack workspace online with one `terraform apply`, from connection to finished Claude setup. The developer searches the provider for something that links the workspace and something that builds a new Bundle, and finds neither.

Neither exists. For Claude Tag, a beta available to Claude Enterprise organizations only, the `anthropics/anthropic` provider has no resource that creates a Bundle and none that connects a workspace. Both steps can be done in claude.ai.

Terraform can handle the attachment. The `anthropic_beta_claude_tag_bundle_target` resource manages a Bundle target, which attaches a Bundle to a channel or a workspace. The franchise's rollout therefore has a manual part, connecting the workspace and creating the Bundle in claude.ai, and a coded part that declares one Bundle target for each channel or workspace that should have the Bundle.